# Design note: two files behind Gmail access in the Accounting Email Listener

The Accounting Email Listener, a Python script in the email-agent demo of anthropics/claude-agent-sdk-demos, reaches Gmail through two files with different origins.

**`credentials.json` is supplied by the user.** It comes from a Google Cloud Console project in which the Gmail API has been enabled through "APIs & Services" > "Library". In "APIs & Services" > "Credentials", the user creates an OAuth client ID with the application type "Desktop app", downloads it under the name `credentials.json` and places it in the email-agent directory.

**`token.pickle` is produced by the script.** It doesn't exist until the listener has been started for the first time:

```bash
source venv/bin/activate
python accounting_email_listener.py
```

That first launch opens a browser, where the user authenticates with Gmail and grants the necessary permissions. The Gmail authentication token is then saved as `token.pickle` for future use.

**Recovery follows the same split.** For an authentication problem, the check on `credentials.json` is about location: it has to be in the correct place. The remedy involving `token.pickle` is removal: delete it if needed and re-authenticate.

**Handling is the same for both.** Each file contains sensitive data, and neither may ever be committed to version control.